**dd-checklist: output format**

By default, the dd-checklist skill in Anthropic's anthropics/financial-services repository (private-equity plugin) calls for an Excel workbook with a tab for each diligence workstream. Its output step also lists a summary dashboard showing % complete by workstream, outstanding items and red flags, along with a weekly status update format for the deal team.